**Q: I have a pile of throwaway test conversations in the Claude app. Do I really have to open each one and delete it separately?**

You don't. The Claude app can delete multiple conversations at once:

1. Hover over the left side of the window and select "View all" to go to Recents, your list of conversations.
2. Hover over a test conversation you want gone and check the selection box that appears. Do this for each one you want to remove.
3. With your selections made, click the "Delete Selected" button.

Opening a conversation, clicking its name at the top of the screen and choosing "Delete" is the method for a single chat. For a batch of them, use Recents and "Delete Selected".